The ip-legal portfolio skill in Anthropic's claude-for-legal repository explains to non-lawyer users why it gates recording certain actions as "filed". The actions it names are a §8 declaration (a US trademark Declaration of Use), a §9 renewal, a patent maintenance fee payment and an international annuity. If the record is wrong, through a missed due date, wrong entity size or wrong specimen of use, the real deadline doesn't move and the asset can still lapse.